At a trade fair, the founder of a valve company sees a competitor's product that looks a lot like something her firm patented years ago. Back at the office she wonders how many other products on the market might rely on her patents, and how she would lay out the evidence.

The Patsnap IP Plugin for Claude, made by Patsnap, includes a skill for this called ip-eou-investigation. It is used when looking for third-party products that may use your own patents. The skill finds the relevant patents, explains their key claim features, researches competing products, and maps the evidence into a comparison.

For the founder, the starting point is her own patents, and the valve from the fair is the kind of competing product to research. The skill's stated target is products that may use the patents.